A solar-installation company's prompts beg its agents, "please don't edit the wiring reference notes." A second worry is that years of residential notes now share space with a new commercial business.

Access levels on Claude Managed Agents memory stores (beta) address both. A memory store carries information across sessions, and a session attaches it with `read_only` or `read_write` access. `read_only` fits two cases.

The first is a session that only consults shared reference material, such as the wiring notes. It doesn't need `read_write`, and keeping write access to sessions that add memories makes growth easier to trace.

The second is a store that has outgrown its useful scope. The developer attaches a fresh store for commercial work and the residential one as `read_only`, so the agent reads both and writes only to the new one.

Session endpoints, including attaching a store, use the `managed-agents-2026-04-01` beta header.